**One outage timer for two clouds**

A subtitle-translation service runs two Claude workspaces, one writing to Amazon S3 and one to Google Cloud Storage. Its developer is building a countdown for storage incidents and wonders how long each product keeps answering users once its bucket turns unwritable.

With Enterprise Frontier Safeguards (EFS, in beta), one timer covers both. If Anthropic can't write Sealed Safety Data (encrypted prompts, responses, and model reasoning) to the bucket, requests to the workspace keep working during a grace period of up to 24 hours, on Amazon S3 and on Google Cloud Storage alike. After the grace period, Anthropic might refuse requests. Since "up to" marks a ceiling, the countdown should treat 24 hours as the longest case. The deadlines for deleting undelivered data are a separate matter and aren't identical across the two clouds.